Which Anthropic SDK profile file may go into a repository or container image? The one holding settings: `version`, `authentication`, `organization_id`, `workspace_id`, and `base_url` are non-secret, and they live in `<config_dir>/configs/<profile>.json`, where `<config_dir>` is the SDK's configuration directory.

Token material is a different matter. The cached `access_token`, its `expires_at`, a `version`, and the `refresh_token` from interactive sign-in are stored in a secret file that the SDK writes with `0600` permissions. That file is `<config_dir>/credentials/<profile>.json`.